**Lifetime of mounted GitHub repositories in Claude Managed Agents**

A `github_repository` resource in Claude Managed Agents (beta) stays attached for the whole lifetime of the session that mounted it. The set of repositories is chosen in the `resources` array at session creation. A running session lets you list those repositories and rotate their authorization tokens, but changing which ones are mounted requires creating a new session.